`client.messages.batches` is the namespace in Anthropic's TypeScript SDK that wraps Claude's Message Batches API, whose HTTP endpoint is `POST /v1/messages/batches`. Its methods are `create` (submit a batch of Messages API requests), `retrieve` (fetch the batch's current state), `results` (read the outcome of each request) and `cancel` (cancel the batch). The `client` object comes from the `@anthropic-ai/sdk` package:

```typescript
import Anthropic from "@anthropic-ai/sdk";

const client = new Anthropic();
```